`.dashboard-container` and `.dashboard-header` carry the page layout in the build-dashboard skill of Anthropic's Data Analyst plugin. The container is centered and limited to 1400px. The header has the dark `--bg-header` background and is a flex row that wraps, with its items pushed apart by `space-between`. The body text uses a system font stack. The excerpt shows the relevant declarations.

```css
body {
    font-family: -apple-system, BlinkMacSystemFont, 'Segoe UI', Roboto, sans-serif;
}

.dashboard-container {
    max-width: 1400px;
    margin: 0 auto;
}

.dashboard-header {
    background: var(--bg-header);
    display: flex;
    justify-content: space-between;
    flex-wrap: wrap;
}
```